**`skills.s3_mount.mount_path` in `anthropic_beta_bedrock_agent`**

`mount_path` says where an S3 skills folder is mounted in the sandbox, within `skills.s3_mount` of the Anthropic Terraform provider's `anthropic_beta_bedrock_agent` resource (a Managed Agents agent on Amazon Bedrock). It is a path under `/mnt/` made of letters, digits, `.`, `_`, `-` and `/`, with no empty, "." or ".." segment and no trailing `/`. The limits are 1024 characters overall and 255 in each segment. It cannot be `/mnt/workspace`, `/mnt/memory`, or anything under either.

```terraform
mount_path = "/mnt/skills"
```